Sunita administers Claude Code for a logistics company. Engineers there built a plugin that feeds incident alerts into their sessions, and everyone starts it with `--dangerously-load-development-channels` because it lives in the company's own marketplace and isn't on the approved allowlist. The plugin is a channel, an MCP server that pushes events into a Claude Code session.

As an admin, she can approve it by including the plugin in the organization's own `allowedChannelPlugins` list. That list replaces the default Anthropic allowlist; it does not add to it. The default is the set of channel plugins in `claude-plugins-official`, so Sunita should also list any of those that her engineers still rely on. Channels are in research preview, and a Team or Enterprise organization must explicitly enable them as well.